**Claude Code process exit in a deployed Claude Agent SDK service**

A CLI process exit mid-run means the `claude` subprocess that the Claude Agent SDK spawned has ended while the run was still going. There is no single error for this failure. What your application receives is determined by two things: the SDK language, TypeScript or Python, and whether the CLI reported an error result before it exited.